At a property management office, Hana is asked to append a short note page to a lease packet that already exists as a PDF. Her tooling is JavaScript, and she needs the steps in order.

The pdf skill reference of the research agent in Anthropic's claude-agent-sdk-demos repository shows them with pdf-lib, a JavaScript library for creating and modifying PDFs:

```javascript
import { PDFDocument } from 'pdf-lib';
import fs from 'fs';

async function manipulatePDF() {
    const existingPdfBytes = fs.readFileSync('input.pdf');
    const pdfDoc = await PDFDocument.load(existingPdfBytes);

    const pageCount = pdfDoc.getPageCount();
    console.log(`Document has ${pageCount} pages`);

    const newPage = pdfDoc.addPage([600, 400]);
    newPage.drawText('Added by pdf-lib', { x: 100, y: 300, size: 16 });

    const pdfBytes = await pdfDoc.save();
    fs.writeFileSync('modified.pdf', pdfBytes);
}
```

Hana reads the file with `fs.readFileSync`, loads the bytes, and checks the length with `getPageCount()`. `addPage([600, 400])` returns the new page, and `drawText` writes on it at a position and size. `pdfDoc.save()` returns bytes, so `fs.writeFileSync` is the call that puts `modified.pdf` on disk.